The `updated_at` field of a credential is where the Claude Tag API's no-op rule has its exception. Normally a request that alters nothing writes nothing. A request that sends a credential's secret always moves this field, even when nothing else is altered. Java and PHP call it `updatedAt`, and C# and Go call it `UpdatedAt`. The Claude Tag API is in beta and can be used by Claude Enterprise organizations only.